**Same system message works sometimes and fails other times**

*I'm puzzled. My code pushes a `system.message` to a Claude Managed Agents session, and it's usually accepted. Now and then the API refuses it. I tried bundling it with a user message and that got refused too.*

Check the session's stop reason when it fails. Claude Managed Agents (beta) restricts system messages while a session is idle on `requires_action`, meaning tool events are pending. In that state the API rejects a `system.message` sent alone or with a `user.message` until you resolve those events.

You can resolve the pending tool events first, or put the `system.message` after a tool result event in the same request. One exception exists: a session with async tools can accept a `user.message` with the `system.message` placed after it.